Aisha runs IT for a research institute whose nightly scheduled tasks sometimes hit an overloaded model. She wants to know which backup gets used, and whether she can steer that.

In Claude Desktop on third-party (3P) 20.10192.0 or later, the candidates come from her configured model list. When a model is overloaded or failing, the app selects at most two other Opus models plus one Sonnet model. Entries marked with `isFamilyDefault` rank first, followed by the newest models. Any model with a smaller context window than the work is using gets skipped.

Aisha therefore marks her preferred entries in `inferenceModels` with `isFamilyDefault` and lists alternatives with large enough context windows. This switching covers scheduled task runs, project chats, and other chats and tasks in projects with a project chat. Other chats, tasks, and Code sessions don't switch.